# How to add a repository to Claude Code Review and tune it

These steps are for an Owner or Claude Ship admin whose Claude organization has already set up Code Review, Claude's review of GitHub pull requests. The GitHub account you connected to Claude needs write access to each repository you add.

1. Open **Organization settings > Claude Ship** on claude.ai and click **Add** above the **Repositories** table. The **Add a repository** dialog opens.
2. Select the repositories and click the button that adds them. Its label counts your selection, so two repositories give **Add 2 repositories**.
3. If these are the organization's first repositories, the **Choose what Claude does on these repositories** dialog appears next. Leave **Code review** selected, and if **Steward** is selected and you can change it, clear it unless you also want PR Steward. Click the dialog's button. It reads **Turn on** or **Done**, and Code Review is on afterward in both cases.
4. Check when reviews will run. A repository added this way starts at **After every push**. The exception is a repository whose GitHub organization is covered as a whole, meaning **Review runs** was set on the organization's row. That repository takes the row's setting.
5. To change the timing, click **Edit** on the repository's row and select a **Review runs** option. The selection saves immediately, and the **Code review** column displays it as Once per PR, Every push, or Manual.
6. To change how thorough reviews are for this repository, select a **Review level** in the same **Edit** dialog. The first option, **Default**, follows the organization's level. This selection also saves immediately, and it applies to reviews that start after the change.